**Q: If I list three hooks under one matcher in a Claude Code plugin, they run top to bottom and the wait adds up, correct?**

No. According to the hook-development reference in Anthropic's plugin-dev toolkit, hooks run in parallel, and for that reason each should be designed to work independently of the others. Its example places three hooks on `PreToolUse` with matcher `"Write"`: a command hook running `bash check-size.sh` with timeout 2, a command hook running `bash check-path.sh` with timeout 2, and a prompt hook with the prompt "Check content safety" and timeout 10. All three run simultaneously, which the reference says reduces total latency.